**Q: If one of our provisioned skills breaks, does Claude for M365 pull in skill number 201 to fill the gap? And how would I even see what broke?**

It doesn't fill the gap. When an admin-provisioned skill from your bootstrap endpoint fails to load (third-party deployments through Bedrock, Vertex AI, Foundry, or an LLM gateway), the add-in doesn't replace it with a later skill from the `skills` array.

To check for failures, select the + button at the bottom of the chat pane, and then select Skills. A note at the top of the list names up to three skills that failed and gives the number of any others.

The note may not cover every failure: it leaves out a skill that still has a copy from an earlier load.